To make a trade study's scoring reviewable, each cell of the table can carry three values: a raw score, a normalized score and, under the winning combination of weights, that cell's contribution to the total. Rows hold the options, columns hold the criteria, weighted totals are ranked per option, and each score is cited to where it came from according to `matrix-and-scoring.md`. This layout is the comparison table specified by the trade-study-report skill in the Claude for Manufacturing plugin.